**Before I plan a sprint around automating Claude Tag: is the API generally available, and who's eligible?**

The Claude Tag API isn't generally available; its status is beta. Eligibility is limited to Claude Enterprise organizations, so confirm that your organization is one before scheduling the work.

The feature's beta header is `experimental-claude-tag-2026-10-21`. The beta status also shows in the API's naming: Bundles are found on `beta/organization/claude_tag/bundles`, and in the Anthropic Python SDK the calls sit under `client.beta.organization.claude_tag`, as in `client.beta.organization.claude_tag.bundles.targets.retrieve`, which reads the record of one Bundle attached to a Slack channel or workspace.